### Four eval scores, one slide for finance

*Finance wants a single line on our Claude API cost project. The model comparison, the prompt rounds and the effort tests each produced a score. Do I average them?*

Averaging won't help, because none of those is the number to present. They are selection scores: each picked a winner on the same data that measured it, and three sequential selections (model, prompt, effort) overstate the combined win. Give finance the result of the joint confirm, the closing run of an eval-driven cost-reduction search. It tests the chosen model, prompt and effort level together as one configuration, and its pass criteria are registered before it starts. Run it at n>=3, on held-out cases if any exist.